`Skill(mcp__docs__*)` in the `ask` permission rules of Claude Code makes you see a prompt each time Claude loads a skill from the MCP server named `docs`.

```text
Skill(mcp__docs__*)
```

With an ask rule, Claude needs your approval on every load, including in auto, plan, and `bypassPermissions` modes. A skill whose command you type at the prompt or send over Remote Control can still load without approval. Rules in this form require Claude Code v2.1.331 or later.